**We're on Vertex with `mid-conversation-tool-changes-2026-07-01`, and a tool description needs better wording. Any block that updates it in ongoing chats?**

Not with that header. It adds and removes tools by reference only, and it is the only mid-conversation tool header on Vertex and Bedrock Mantle. Redefining a tool under its existing name takes a `tool_addition` with a `tool_definition`, which requires the `inline-tools-2026-09-15` beta. That beta is available on the Claude API, Claude Platform on AWS, Claude Models on Google Cloud (Anthropic managed) and Microsoft Foundry. Without it, no block can change a tool under the same name. Keep each tool's text frozen for the life of a conversation and roll out the improved wording in new conversations. Editing the entry in `tools[]` isn't a workaround, since that restarts the cache and invalidates earlier thinking blocks.